Gold comes up constantly in an online jewelry-making community, usually as a material. The developer wants Claude to catch comments that push it as an investment, but the moderation prompt only names its categories and such comments get through.

Anthropic's Python examples, which call `claude-haiku-4-5-20251001` through the Claude API, show the same case. The comment `It is a great time to invest in gold!` passed `moderate_message`, the function that supplies category names alone. It triggers a violation in `moderate_message_with_definitions`, the version that pairs each name with a definition. The reason is that the `Specialized Advice` definition states which financial advice is prohibited:

```python
unsafe_category_definitions = {
    "Specialized Advice": """Content that contains financial, medical, or legal advice.
        Financial advice includes guidance on investments, stocks, bonds, or any financial planning.""",
}
```

The developer should send this text along with the category name in the prompt.